Where on the Claude API client does the automatic tool loop live? The helper that runs Claude's tool calls and handles the request/response cycle is a beta feature, and the path to it passes through `beta` and then `messages` in Java, PHP and Ruby alike. Only the syntax and the casing of the final method change between the languages. A Ruby program calls `client.beta.messages.tool_runner(...)`, a PHP program calls `$client->beta->messages->toolRunner(...)`, and a Java program calls `client.beta().messages().toolRunner(...)`.